Priya maintains an internal fork of the email-agent demo from the anthropics/claude-agent-sdk-demos repository. Before pulling upstream changes, she wants to know what has moved since she last synced, and she has been reading commit diffs one by one to find out.

The demo's changelog is the faster route, because it records all notable changes to the project. Its layout is based on Keep a Changelog 1.0.0, so Priya finds entries grouped under version headings, with an Unreleased heading above them. The project also adheres to Semantic Versioning 2.0.0 for its version numbers. When she opens it, she sees an Unreleased entry listing "Initial project setup and configuration" as a chore, followed by version 1.0.0, dated 2025-08-01.